An invoice-processing service tries to absorb the cost of a goodwill rerun for a customer, and the Claude API turns the call down with the code `linked_billing_required`. Calls charged to that same customer go through.

In Linked billing, a beta feature of Claude Platform OAuth apps, this code means that Anthropic has limited the operator's organization to billing customers. Such an organization can't pay for requests itself. Both ways of self-paying are refused: leaving `billing_policy` out, and setting `bill_to` to `"self"`. On `/v1/messages`, the code appears in `error.details.error_code`.

The service has to bill the linked customer. It names the customer's user profile in the `anthropic-user-profile-id` header, sends the `user-profiles-billing-2026-10-01` beta header, and sets this `billing_policy`:

```json
{"type": "billing_policy", "bill_to": "user_profile"}
```